**Paging through Analytics API cost results**

*The response to my Claude Tag cost query says `has_more: true`. Now what?*

More rows are waiting. When a response from the Analytics API cost endpoint, `/v1/organizations/analytics/cost`, has `has_more` set to `true`, take its `next_page` value and repeat the same request with that value as the `page` parameter. Check `has_more` on the new response and keep going until you have every row. The endpoint is in beta, so each repeated request still needs the `anthropic-beta: analytics-usage-cost-2026-08-24` header, along with your `read:analytics` key for the Claude Enterprise organization. Stopping after the first page while `has_more` is `true` leaves rows out of your Claude Tag spend report.